A user who wants a phone mockup, a tweet screenshot or a bar chart does not need to design a template first. Ready-made utility templates exist for those jobs, and also for website captures, comparison charts, app store screenshots and background removal, among others. Claude reaches them through the Orshot connector, whose Claude marketplace listing presents them as a way to start instantly without design work.